**Orienting yourself in an inherited spreadsheet**

An HR planner might inherit a model with four tabs (Assumptions, Headcount, Compensation, Summary) and formulas linking everywhere. Before editing it, the planner needs to learn where assumptions are kept, how totals are built up and which cells feed other sheets. Typing "Walk me through this workbook—what's on each tab and how do they connect?" into Claude for Excel produces that map of the data flow. The short opener "Walk me through this workbook" suits any inherited file. The sidebar is offered on every paid plan.